**Q: Importing memory into Claude is a paid-plan thing, right?**

It isn't limited to paid plans. Memory import, which brings memories from another AI provider into Claude, is available on Free, Pro, Max, Ultra, Team, and Enterprise plans, on the web and in Claude Desktop. The exception is Enterprise organizations that use the legacy memory experience, where imports aren't currently available. You have the legacy experience if you see Memory in Settings > Capabilities, or a "Generate memory from chat history" setting in the updated Settings layout. The import feature is experimental, and Claude may not always successfully incorporate imported memories.